# Two classes of Go module in a `limited` sandbox

Go modules behave unevenly in a Claude Managed Agents (beta) cloud sandbox that uses `limited` networking. The dividing line is the host in the module's path.

## Modules on well-known public hosts

For hosts like `github.com`, `golang.org` and `k8s.io`, the module proxy `proxy.golang.org` and the checksum service `sum.golang.org` fully serve most modules. Anthropic decides which hosts belong to this class. An environment's `allowed_hosts` list has no effect on membership, and it also can't widen what Go's services accept: `proxy.golang.org`, `goproxy.io`, `go.dev` and similar services take only some `GET` and `HEAD` requests whether or not they are listed.

## Modules on any other host

Everything else gets partial service. The proxy hands back only versions it cached earlier. The checksum service responds with a 404 error, which prevents Go from recording the module in `go.sum`. A version that `go.sum` already contains is unaffected by the 404, since no lookup is needed for it.

The rule applies to dependencies too. A module from `github.com` can still trigger the 404 when one of its dependencies lives on a host such as `go.example.com`.

## Why installation time matters

`GOPRIVATE` and `GONOSUMDB` are the Go settings that work around the second class. Both skip verification against `sum.golang.org` and suit trusted hosts only. The agent sets them inside a session, whereas Go modules named in the environment's `packages` field are installed earlier, before the agent can set anything. A module from outside the well-known list should therefore be installed during the session.